Handling text one way and tool requests another calls for knowing which kind of block a Go program is looking at. With the Anthropic Go SDK, a type switch over each entry of `message.Content` sorts them: text arrives as `anthropic.TextBlock`, and a request to run a tool arrives as `anthropic.ToolUseBlock`. If only the text matters, the assertion `.(anthropic.TextBlock)` is enough. Both forms operate on the value from `block.AsAny()`.

```go
for _, block := range message.Content {
	switch block := block.AsAny().(type) {
	case anthropic.TextBlock:
		println(block.Text)
	case anthropic.ToolUseBlock:
		println(block.Name)
	}
}
```